Sending both stdout and stderr to a pipe or a file leaves Claude Code's purge command unable to display a prompt. Piping or redirecting stdin and stdout together has the same effect. In the first case `claude purge` reports `Claude Code can't show a prompt here: stdout and stderr are both piped or redirected`. In the second, its wording is `Claude Code can't prompt here: stdin and stdout are both piped or redirected`. Either message traces back to how the command's streams were connected when it ran.